After a redeploy, Oluwaseun's server forgot a customer's "permanent" callback registration. The customer never renews, so nobody noticed that incident notifications had stopped.

The MCP Events Extension (SEP-3415, 2026-10-05) addresses this failure directly. A server grants a webhook subscription no expiry by answering `ttlMs: null` on `events/subscribe` with `refreshBefore: null`. It then MUST persist that subscription across restarts. The client is not expected to refresh or unsubscribe, ever, so it would never detect or repair one that was silently dropped. Oluwaseun needs to move these subscriptions out of memory and into durable storage.

Expiry also stops collecting orphans and dead endpoints. To cover that, his server MAY drop a no-expiry subscription after sustained delivery failure over a server-defined window, and it SHOULD attempt a `terminated` envelope when it does so.